**Seeing the effect of spend limits on a Claude Enterprise organization**

After setting spend limits, an admin may want to know how they are affecting members. Claude Enterprise shows this at the top of the Usage page in Organization settings. The view was designed for usage-based Enterprise plans, so an organization that has no usage-based seats gets only the current count of members who are blocked or close to their limit. Look for the heading "Blocked by a spend limit."